**`/remote-control` after signing out in VS Code**

`/remote-control` is the command that turns Remote Control back on in Claude Code's VS Code chats once the user has signed in again. It became necessary for this purpose in version 2.1.348, released December 15, 2026, which changed signing out in VS Code so that it also switched off Remote Control in open chats.